**Design Note: A Workspace Inventory on Google Cloud (Anthropic Managed)**

**Goal.** Produce a table with one row per Workspace, built from the List Workspaces endpoint of Anthropic's beta organization API, for an organization that reaches Claude through Google Cloud (Anthropic managed).

**Request.** The job calls `claude.googleapis.com` and authenticates with an access token printed by `gcloud`. The endpoint path follows the `claudeOrganization/invoke` segment:

```bash
curl https://claude.googleapis.com/v1/projects/$ANTHROPIC_GOOGLE_CLOUD_PROJECT/locations/global/claudeOrganization/invoke/v1/organizations/workspaces \
    -H 'anthropic-version: 2026-10-21' \
    -H "Authorization: Bearer $(gcloud auth application-default print-access-token)"
```

**Headers.** The endpoint lists two optional headers, the string `anthropic-version` and the array `anthropic-beta` (AnthropicBeta values). The job sends the first and omits the second.

**Columns.** The layout follows the example Workspace object, whose `type` is `"workspace"`:

- Identity: `id` (`wrkspc_...`), `name`, `display_color`
- Dates: `created_at`, `archived_at`
- Other identifiers: `compartment_id`, `external_key_id` (`ekey_...`), `user_profile_id` (`uprof_...`)
- Labels: `tags`, kept as key-value pairs such as `"env": "prod"`

**Flattening nested objects.** Two fields, `data_residency` and `inference_data_privacy`, each expand into three columns:

| Column path | Example value |
|---|---|
| `data_residency.allowed_inference_geos` | `"unrestricted"` |
| `data_residency.default_inference_geo` | `"global"` |
| `data_residency.workspace_geo` | `"us"` |
| `inference_data_privacy.human_review.type` | `"disabled"` |
| `inference_data_privacy.safeguards_storage.type` | `"internal"` |
| `inference_data_privacy.transcripts_storage.type` | `"internal"` |

The job records whatever each Workspace returns and does not hard-code these example values.

**Coverage.** The request above returns one page and excludes archived Workspaces and the default Workspace. The production job adds `include_archived=true` and `include_default=true`, then passes each response's `last_id` as `after_id` while `has_more` is `true`.